An entire Claude or Claude Console organization can be shut out, Owners included, when its single sign-on certificate (SAML) or client secret (OpenID Connect) lapses. Prevention means tracking the expiry date in the Identity Provider and rotating the credential before it arrives. If the lockout has already happened, an Owner or Primary Owner contacts Support from their own email address to regain access. The condition that causes this on Team plans, Enterprise plans and Console organizations is Require SSO being on, since all sign-in options then go through SSO.